An RBAC Role may carry more permissions than the List Connector RBAC Roles endpoint reads, or it may no longer be found at the moment the endpoint reads its permissions. In either case this endpoint of the beta Claude Connectors API (Claude Enterprise only) leaves the role's access undetermined and sets `permission` to `unknown`. Code that folds this value into `blocked` is wrong, since `blocked` means the role does not grant the connector.